**Side effects and pacing of the telemetry destination test endpoint (Claude API)**

The Claude API's Test a Telemetry Destination endpoint leaves the tested OpenTelemetry destination as it was: the configuration, `state` and `delivery_health` do not change.

```
POST /v1/organizations/telemetry_destinations/{destination_id}/test
```

The endpoint also works on a disabled destination. Callers should wait 10 seconds between tests of one destination, since a request that comes sooner may be answered with status 429.